Interleaved thinking explains reasoning that surfaces partway through a loop of tool calls on Claude Platform. With it, a supported model such as Claude Opus 5 can think after each tool result instead of only at the start of the turn. Developers should take the feature into account in two planning tasks: setting output limits and estimating cost for a task that involves many tool calls.